**Multiple domains in a Claude for Government tenant**

A Claude for Government tenant can have more than one email domain, but the reverse does not hold: a verified domain can belong to only one tenant. Adding domains does not multiply the administration, since the tenant keeps one set of admin portals regardless of how many are verified. The organization each person joins is decided by the routing rules, which tenant administrators write on the Identity and access page.